A teaching assistant for a software course is about to recommend a branch-cleanup tool to students, and he first wants to know what it will run on their machines and in what sequence.

For the `clean_gone` command in the commit-commands plugin (anthropics/claude-plugins-official), the answer is three steps, given to Claude in a fixed order. First, Claude lists the branches to spot any with [gone] status, meaning deleted on the remote but still present locally:

```bash
git branch -v
```

Second, it lists worktrees to identify which ones belong to [gone] branches and need removing:

```bash
git worktree list
```

Third, it runs a bash loop that removes those worktrees and deletes the [gone] branches. The two listing commands come before anything is removed, so the students see the state of their branches before the loop acts.